Nested copies of `slab/`, `slab-manifest/`, and `media/` follow the same rules as the top-level ones in a customer-owned Amazon S3 bucket for the Enterprise Frontier Safeguards (EFS) beta. A nested `slab-manifest/` builds up just as the top-level one does, and nested `slab/` versions get the same protection against permanent deletion. The parent prefix, in buckets that use it, is `safeguards-data/`.